Fixed PDF reports keep frustrating a developer who is building an AI agent for a real estate lender. The agent has to compare a property with its peers and then examine cash flow, in an order that changes from one request to the next.

The analytics layer of TreppMCP, Trepp's connector on the Claude marketplace, is shaped for this kind of use. It offers benchmarking, comparables, market aggregates, risk and performance measures, and cash flow analysis. These are exposed as callable capabilities, meaning functions that an agent can invoke, and not as static reports. An agent can compose them into analytical workflows. For the developer's case, that means the agent can call on comparables for the peer comparison and cash flow analysis for the next step, combining them as each request demands.